Amazon Bedrock is the one platform where Claude Fable 5.2 is addressed by an inference profile ID. The other platforms that offer the model share a single name for it. They are the Claude API, for all customers, Claude Platform on AWS, both the Anthropic managed and Google managed versions of Claude Models on Google Cloud, and Claude in Microsoft Foundry on Anthropic infrastructure. On each of them, the model ID is `claude-fable-5-2`.